*Copy-pasteable example please: Anthropic Java SDK client, explicit proxy host and port, imports included.*

The proxy is described with two JDK classes. `java.net.InetSocketAddress` holds the hostname and port, and `java.net.Proxy` wraps that address with a type:

```java
import com.anthropic.client.AnthropicClient;
import com.anthropic.client.okhttp.AnthropicOkHttpClient;
import java.net.InetSocketAddress;
import java.net.Proxy;

AnthropicClient client = AnthropicOkHttpClient.builder()
    .fromEnv()
    .proxy(new Proxy(Proxy.Type.HTTP, new InetSocketAddress("proxy.example.com", 8080)))
    .build();
```

Substitute your own host and port for `proxy.example.com` and `8080`. Keep `Proxy.Type.HTTP` even for encrypted traffic, because that type carries HTTPS requests too. Should the proxy ask for a password, add a `proxyAuthenticator()` call to the same builder.